While a newly selected customer-owned Amazon S3 bucket is still taking effect for Enterprise Frontier Safeguards (beta), Sealed Safety Data can end up in Anthropic-managed storage. On Claude Platform, one kind of workspace is an exception: during the wait, Anthropic keeps no more of its data than its prior arrangement allowed. The exception covers an already existing workspace on Legacy Zero Data Retention (ZDR) that is receiving a bucket for the first time.